**Built-in retries: the Anthropic Java SDK's starting value**

The retry limit of the Anthropic Java SDK is two unless the client is configured differently. A Claude API request that fails with one of the retryable errors is therefore sent up to two more times, and together with the original call that makes three attempts. Only certain failures qualify: connection errors, timeouts, and the statuses 408, 409, 429 and 5xx. The client builder's `maxRetries` method replaces the default number.